One line per tool can produce an input schema once a Go program has a reusable function for it. With the Anthropic Go SDK, the developer tags a struct's fields with `json` and `jsonschema_description`, then calls `Reflect` from `github.com/invopop/jsonschema` on a zero value of that struct. The result's `Properties` and `Required` fill the `anthropic.ToolInputSchemaParam` that describes the tool's input to the Claude API. A generic function, here named `GenerateSchema`, packages those steps.

```go
type GetCoordinatesInput struct {
	Location string `json:"location" jsonschema_description:"The location to look up."`
}

var GetCoordinatesInputSchema = GenerateSchema[GetCoordinatesInput]()

func GenerateSchema[T any]() anthropic.ToolInputSchemaParam {
	reflector := jsonschema.Reflector{AllowAdditionalProperties: false, DoNotReference: true}
	var v T
	schema := reflector.Reflect(v)
	return anthropic.ToolInputSchemaParam{Properties: schema.Properties, Required: schema.Required}
}
```